**Before I add the Zoho Sprints connector to Claude, which tools does it expose? Exact names, please.**

Four tools are listed for the Zoho Sprints MCP connector in the Claude marketplace:

- `ZohoMCP_executeTool`
- `ZohoMCP_getFeatures`
- `ZohoMCP_getSchema`
- `ZohoMCP_listTools`

All four names begin with the prefix `ZohoMCP_`, followed by `executeTool`, `getFeatures`, `getSchema` or `listTools`. None of them is named after a specific object such as a sprint or a work item. The connector that provides these tools is described in its marketplace listing as letting AI assistants manage agile projects, sprints and work items using natural language.